Home brewers type questions into a small Python console tool and watch the reply print live. Its maker has three requirements for one call: live text, a chat that stays on a backup model once it takes over, and a footer naming who answered.

Client-side fallback (beta) in the Claude Python SDK does this by opening the conversation's state object and the stream in a single `with` statement:

```python
from anthropic import Anthropic, BetaFallbackState, BetaRefusalFallbackMiddleware

client = Anthropic(
    middleware=[BetaRefusalFallbackMiddleware([{"model": "claude-opus-4-8"}])],
)
state = BetaFallbackState()

with (
    state,
    client.beta.messages.stream(
        model="claude-opus-5-5",
        max_tokens=1024,
        messages=[{"role": "user", "content": "Why did my fermentation stall?"}],
    ) as stream,
):
    for text in stream.text_stream:
        print(text, end="", flush=True)
    response = stream.get_final_message()
print("\nServed by", response.model)
```

Text comes from `stream.text_stream`, and the footer comes from `response.model` on the final message. Because certain refusals get no retry during streaming, the tool should also check the stop reason.